Two colleagues at a contract research group finish sessions with Claude on the same afternoon. One asked only for background on similar trials and the other for an entire study document. They compare what each should expect to see at the end.

The clinical-trial-protocol skill in Anthropic's `anthropics/healthcare` repository defines a final output for each mode. In Research Only mode, it tells Claude to display the location of the research summary, `waypoints/research_summary.md`, and to offer to continue with the full protocol. In Full Protocol mode, Claude is to congratulate the user, then display the protocol's location and the next steps. The skill also tells Claude to remind the user of the disclaimers, which say that the protocol is preliminary and is not an FDA or IRB approval.